`block.input` holds the parsed arguments of a `tool_use` block in a Claude API response. With eager input streaming (`eager_input_streaming: True`), the Anthropic Python SDK's tolerant parser can fill it with a silently truncated or mistyped value, for example at an unescaped inner quote. It has to be validated before the tool runs: for a `write_file` tool, that it is a `dict` with string `path` and `contents`.

```python
args = block.input
valid = (isinstance(args, dict) and isinstance(args.get("path"), str)
         and isinstance(args.get("contents"), str))
```